Every new hire on a data team gets a chat message with the shared development machine's address and types it into Claude Desktop by hand, typos included. The team lead wants the connection to be there already.

For users who sign in with a Claude account, an admin gives everyone a saved SSH connection by adding an entry to the `sshConfigs` key in Claude Code's managed settings on each computer:

```json
{
  "sshConfigs": [
    {
      "id": "shared-dev-vm",
      "name": "Shared Dev VM",
      "sshHost": "dev.example.com"
    }
  ]
}
```

Deploying this connection doesn't confine anyone to it, because users can add their own `sshConfigs` entries to `~/.claude/settings.json`. If the lead also wants to limit which hosts Desktop connects to, that requires the `sshHostAllowlist` key.